**One handler for several kinds of event**

A freelance developer writes a single logging function for an agent and casts its argument to `any`, because different events seem to bring different fields. The TypeScript Agent SDK has proper types for this. A hook is a callback tied to an agent event, and its first argument is a `HookInput`, the union of all hook input types. There is one type per hook event, named after the event: `PreToolUseHookInput`, `PostToolUseHookInput`, `SessionStartHookInput` and so on.

All of these types extend `BaseHookInput`, so shared fields such as `session_id` are readable on any of them. For event-specific fields, he can check `hook_event_name`:

```typescript
function log(input: HookInput) {
  console.log(input.session_id);
  if (input.hook_event_name === "PreToolUse") {
    console.log(input.tool_name);
  }
}
```

Inside the check, the input is a `PreToolUseHookInput`, which has `tool_name`.